Testing a new inbox watcher, a freelance bookkeeper's developer sees the very first check return no messages although the inbox is full. She also wonders whether to parse the string `historyId_99842` to work out her position.

Both puzzles come from how cursors work in `events/poll`, part of the MCP Events extension in SEP-3415 (Final, created 2026-10-05). A request with `cursor: null` means "start from now". The server answers it with no events and a fresh cursor for later polls, so the empty first result is correct.

The cursor itself is opaque and defined by the server, so she should not interpret it. Her client stores whatever value the response returned and passes it back on the next poll:

```json
{
  "name": "email.received",
  "arguments": {"from": "*@anthropic.com"},
  "cursor": "historyId_99842"
}
```